At a travel booking company, a solutions architect must explain in a design review what sits between the customer's screen and the ongoing chat with the bot. The virtual-agent skill of the Zoom plugin, a partner-built Claude plugin in anthropics/knowledge-work-plugins, gives the order for a Zoom Virtual Agent integration.

According to the skill, the chain starts at the host app, meaning the company's own web or mobile application. From there it runs to the Zoom Campaign SDK, whose script file is `zcc-sdk.js`. The next layer is campaign or entry routing, and after routing comes the bot conversation state. The architect can therefore present four layers in sequence: host app, Zoom Campaign SDK, routing, conversation state. The skill lists two more layers after these, a native bridge and backend automation, and marks both as optional.